**The `self` entry in `predefined_agents` and web tool settings**

In Claude Managed Agents (beta), the `predefined_agents` list of `subagents` can hold this entry:

```json
{"type": "self"}
```

A `self` entry carries no web settings of its own. For `web_search` and `web_fetch`, it follows whatever the session's agent, meaning the agent that the multiagent session runs, currently has configured. That includes the domain lists `allowed_domains` and `blocked_domains`.